**Proactive Recommendations step of the client-review skill**

Proactive Recommendations is Step 5 of the `client-review` skill in the meeting-prep-agent plugin of Anthropic's anthropics/financial-services repository. Based on the review, Claude is told to suggest:

- rebalancing trades, if drift from target allocation exceeds thresholds
- tax-loss harvesting opportunities
- cash deployment or withdrawal planning
- Roth conversion opportunities, if applicable
- beneficiary updates or estate planning needs
- an insurance review: life, disability and LTC (long-term care)

The repository's README states that its agents draft work product for review by a qualified professional and that nothing in it is investment, legal, tax or accounting advice.